Hooks, `CLAUDE.md` files and `settings.json` settings can be studied one at a time, but seeing them combined calls for a complete Claude Code setup. The Anthropic DevRel team shares end-to-end personal setups of that kind, as-is and with the note that they are not recommendations. They are kept in `claude-code/workflows/` in the anthropics/claude-code-playground repository on GitHub.